A public library's reading-list builder keeps its own transcript of the Claude agent's replies. After a dropped connection the transcript has a hole, and the app can't tell what state the job is in.

Two C# calls in Claude Managed Agents (beta) answer both questions. With a new stream already open, read the session's status first and its event history second:

```csharp
var status = (await client.Beta.Sessions.Retrieve(session.ID)).Status;
var history = (await client.Beta.Sessions.Events.List(session.ID)).Paginate();
await foreach (var item in history)
{
    if (item.Value is BetaManagedAgentsAgentMessageEvent message)
        foreach (var text in message.Content.Select(b => b.Value).OfType<BetaManagedAgentsTextBlock>())
            Console.WriteLine(text.Text);
}
```

History items expose the same `.Value` types as streamed events, so type checks written for the live loop apply to them too. These types are in `Anthropic.Models.Beta.Sessions.Events`. When the app goes back to reading the stream, it skips the event IDs that it has already handled.